# Decision Guide: What to Give `/brand-voice:generate-guidelines`

The `/brand-voice:generate-guidelines` command belongs to Brand Voice, Tribe AI's plugin for Claude Cowork. It produces LLM-ready brand voice guidelines, and its argument is the set of sources to work from. What you pass depends on what you have.

**You have brand documents.** Name them in the argument. The supported formats are PDF, PowerPoint, Word, Markdown and plain text.

**You have conversation transcripts.** Gong and Granola transcripts are supported through MCP (Model Context Protocol). Notion meeting notes and manual uploads are also accepted.

**You have several kinds of material.** Combining them is allowed, including a discovery report from `/brand-voice:discover-brand` and direct input. Following the plugin's guideline-generation skill, Claude classifies each source as a discovery report, document or transcript, and delegates to the document-analysis and conversation-analysis agents where needed.

**You can only describe what exists.** A description of your material is a valid argument.

**You pass nothing.** The command gives Claude an ordered list of places to check:

1. A discovery report generated earlier in the same session.
2. The file `.claude/brand-voice.local.md`, for known locations of brand material.
3. Connected platforms that may hold existing materials: Notion, Confluence, Google Drive, Box, SharePoint and Gong.

**Nothing turns up.** When all three checks come back empty, Claude is told to suggest running `/brand-voice:discover-brand` first, the plugin's command for searching out brand material.